# Questions about Claude chat sharing: plans, updates, and records

**Can I post a public link to a chat from my company's Claude account?**

Not if the account is on a Team or Enterprise plan, where chats can't be shared publicly. The default audience there is other members of your own organization. An admin can also allow users to invite specific people outside the organization.

**I kept chatting after I shared. How do I get the new messages to my readers?**

A shared chat is a snapshot, meaning a copy of the messages sent before you shared it, and later messages stay private by default. Unshare the chat and then share it a second time, and the snapshot is updated with the new messages.

**Is there a record of the chats I've shared?**

On Free, Pro, Max, and Ultra plans there is. Open Settings > Privacy and, in the Privacy settings section, click "Manage" next to Shared chats.

**What does that record contain?**

It opens as the Shared chats modal, which lists three things per chat: its title, the date it was shared, and its link. You can use the list to review previously shared content or to find a link again.

**The modal says "No shared content found". Is something broken?**

No. Claude shows that message in the Shared chats modal when you don't have any shared chat snapshots.